Chart defaults were left untouched when a landscaping company's developer deployed its crew-dispatch agent to Kubernetes. The federation rule had been created earlier by someone else, and the installer's token exchange is now rejected.

Audience is worth comparing here. The Helm chart for MCP tunnels, a research preview feature on Claude Platform, uses `api.anthropic.com` as its default audience, with no scheme in front. A federation rule may instead be configured with `https://api.anthropic.com`. The strings look nearly identical, but the chart's value has to match the rule's. The developer should read the audience on the rule and, if it carries the scheme, set `api.wif.audience` to `https://api.anthropic.com`. A rule whose audience is the bare `api.anthropic.com` already agrees with the default and needs no override.